"Multiple Meetings and Multiple Instances", a meeting-sdk reference in the partner-built Zoom plugin for Claude, lists three options that usually work for attending two Zoom meetings at once. The first is two devices, which it calls the simplest operationally. The second is two separate processes, for desktop apps. The third, for the web, is two separate browser profiles or containers, and it applies only if the environment supports it.